Enterprise Frontier Safeguards (EFS) is neither a HIPAA-eligible service nor covered under a Business Associate Agreement (BAA). Do not send protected health information (PHI) to any workspace that uses this Zero Data Retention beta. The restriction also shapes who gets in: on Claude Platform, accepting the terms grants EFS access only to organizations that don't process PHI, and a BAA with Anthropic leaves that condition in place.